Aura Intelligence's solution, powered by Claude in Amazon Bedrock, handles six kinds of workforce analysis according to Anthropic's case study. It classifies titles across industries with context preservation, generates reports automatically, and detects anomalies in workforce trends. It also runs sentiment analysis of company reviews, processes and translates multilingual data, and analyzes hiring and exit patterns in real time.